**A type mismatch that is not a bug**

Someone inspecting raw Claude Messages API stream events may notice that a tool's input begins as an object and continues as text, and suspect an inconsistency. The design is deliberate. A `tool_use` block first needs its slot in the content array marked, and an empty object does that. The real value is then built up from delta strings. The marker is the `input: {}` in `content_block_start`, and the strings are the `partial_json` values in the `input_json_delta` events that come after it.